**Claude skills catalog**

The Claude skills catalog is Anthropic's public catalog of skills for Claude, and its entries are contributed by the community. In "Claude for the legal industry," Anthropic includes the catalog among its resources and describes it as "useful for finding pre-built legal skills before authoring your own." A legal team can therefore look there for an existing skill first.